**Splitting a call's time into fixed and per-token parts**

To learn how fast a Claude model writes, record the duration and output token count of every Claude API call and fit one against the other. Two numbers come out. One is a constant that every call pays regardless of length, which approximates time to first token (TTFT) plus network time. The other is how much longer a call runs for each additional token. If that slope is `b` seconds per 100 tokens, then in Python:

```python
rate = round(100 / b)
```

That rate is the model's output tokens per second, or OTPS.